A freelance developer named Tomás has been hired to connect a client's inventory service to Claude and deliver something finished. He worries about stitching together separate guides for planning, coding, sign-in and shipping.

The MCP Server Dev plugin from the Claude plugin marketplace covers that whole path for MCP (Model Context Protocol) servers with three composable skills:

- `build-mcp-server`, the core skill
- `build-mcp-app`, which adds interactive UI
- `build-mcpb`, which packages local servers into installable bundles

Between them, the three skills walk through choosing a deployment model and a tool design pattern, scaffolding code, adding authentication, and packaging for distribution. Because they are composable, Tomás can begin with `build-mcp-server` and bring in `build-mcp-app` or `build-mcpb` if the inventory project calls for widgets or a bundle.